Yuki is designing a workflow in which a trusted lead agent hands scraping chores to less trusted helpers. She hopes the helpers can have narrower network access than the lead while all of them work in one session.

The `openshell-policy` quickstart in Anthropic's claude-quickstarts repository cannot split access that way. In this reference for Claude Managed Agents on NVIDIA OpenShell sandboxes, sub-agents share their session's sandbox, its token and its network policy, so a helper holds whatever the lead holds. The quickstart refuses a session that coordinates other agents in the same way it refuses one with web tools: at admission, unless the profile accepts it.

The README's advice is to give different trust levels different sessions and different profiles. A profile is one kind of agent with its own signed ceiling on network access, so Yuki's helpers would run separately under a profile of their own.